`memo-writer` is the only worker with Write access in Launch Radar, a Claude Managed Agent template in anthropics/claude-for-legal. Its tools are `Read`, `Write` and `Edit`, it has no connectors, and it produces the radar memo at `./out/launch-radar-<date>.md`. It prepends the work-product privilege header taken from the plugin config. The README says to confirm the exact marking with the GC (general counsel) before deploying, because per-jurisdiction variations apply.